**Q: Where in a remote session record do I find the scheduled task's title and how often it runs?**

Nowhere: no session field in the Claude Compliance API carries a Cowork scheduled task's name or schedule. What you get is `scheduled_task_id`, a value with the prefix `trig_` that identifies the task whose run started the cloud session.

It has three limits. The task might no longer exist. The field is `null` when no task is recorded, even if a task started or ran in the session. And `GET /v1/compliance/apps/sessions/remote` has no `scheduled_task_id` filter, so to group by task you list sessions and match the value in your own code. The endpoint is available only to Claude Enterprise organizations.